**I assumed a newer model always gets a higher per-token rate, so I've been mentally discounting the Claude Sonnet 5.5 costs when I compare them with Sonnet 5 in Anthropic's benchmarks. Is that right?**

No such adjustment is needed for input and output tokens. In Anthropic's guide to optimizing for cost and intelligence on Claude Platform, the Claude Sonnet 5.5 figures from the September 24, 2026, benchmark runs use $2 USD per million input tokens and $10 USD per million output tokens. Claude Sonnet 5 figures use exactly the same two prices.

Cache reads, meaning prompt tokens served from the prompt cache, have their own rate. For those Claude Sonnet 5.5 runs it is $0.10 USD per million tokens, applied to the token counts each run recorded.